`HandleWindowsMoveMsg()` tells the Zoom Meeting SDK for Windows to force a re-present at new coordinates. It addresses what happens to the share render when the app's parent window moves: the SDK's child HWND (window handle) moves along automatically, but the D3D swap chain may not update its DWM (Desktop Window Manager) surface coordinates immediately. That delay causes "ghost frame" or "stale composition" artifacts.